"Pull-based" labels the Claude ticket routing integration in which your code does the fetching. On a given schedule, it retrieves the latest tickets from the support ticket system and routes them at that time. Of the two integration approaches, this one is easier to implement than the push-based webhook design. Its weak spot is the pull frequency, meaning how often the fetch runs. Set too high, it might produce unnecessary calls to the ticket system. Set too low, it might leave routing overly slow.